# Worked example: an expired SAML certificate on a Claude Enterprise plan

A company on a Claude Enterprise plan logs in with single sign-on (SSO) through a SAML connection to its Identity Provider (IdP), and **Require SSO for Claude** is on. One morning the IdP's X.509 signing certificate has expired, and Dana, an Owner, can't sign in. Neither can the Primary Owner or any Admin.

**Dana's first idea** is to switch off **Require SSO for Claude**. An administrator can turn that toggle, or **Require SSO for Console**, off at any time, and doing so makes SSO optional for all users. The toggle sits on the **Organization and access** page, however, and Dana can't reach that page, because with the requirement on every sign-in option routes through SSO.

**The actual way out** is Anthropic Support. An IT colleague offers to write in, but the request needs to come from an Owner's or Primary Owner's email address, so Dana sends it from hers. Support verifies her ownership of the organization and helps her regain access.

**The repair is Dana's job.** At claude.ai/admin-settings/organization she clicks "Manage SSO" in the **Authentication** section, finds **Metadata configuration**, clicks "Edit," updates the certificate information, saves, and clicks "Test sign-in."

An expired certificate is only one route to this kind of lockout. An expired OpenID Connect client secret, a change of Identity Provider, or a group mapping that removed the administrators can also leave a Claude or Claude Console organization with no Owner or Admin able to sign in. In each case recovery starts with the same message to Support.